Each change to "Email updates from Anthropic" is recorded in two places: the organization's audit log and the Compliance API. The setting belongs to Claude Enterprise plans and determines whether Anthropic emails members about new features, tips, and occasional offers. Turning it off and turning it on are both changes, so both are recorded, even though members are not notified of either.